The lookback window in the Field monitor template for Claude Managed Agents is the period of time the agent searches, and it defaults to 7 days. Together with a topic, it determines which posts the agent collects. Step one of the instructions directs the agent to arXiv, Hacker News, lobste.rs and high-signal blogs, namely OpenAI, Anthropic, DeepMind and the well-known substacks, to find posts that fall in the window and match the topic.